**Troubleshooting: Claude API citations and JSON output**

Citations are pointers from Claude's answer to passages in documents you supply. Two different symptoms appear when an application also wants JSON.

**Symptom 1: the request fails with a 400 error.**

*Cause.* The request enables citations on a user-provided `document` or `search_result` block and also includes `output_config.format`, the structured outputs parameter. The deprecated `output_format` parameter triggers the same error. One block with citations enabled is enough. Citations must be interleaved with text output, and the strict JSON schema constraints of structured outputs leave no room for that.

*Fix.* Remove the format parameter if you need citations, or turn citations off if you need the schema.

**Symptom 2: the request succeeds, but citations are sparse or absent.**

*Possible cause.* A user or system prompt demands only JSON, for example "Return only a JSON object, no other text." The API accepts this, yet the response might carry few citations or none.

*Fix.* Drop the JSON-only wording. Ask for one line per field and build the structure in your own code:

```text
Extract these fields from the document: grass_color, sky_color.
Answer with one line per field in the form "field: value", and cite the document for each line. After the colon, write only the value, with no explanation or quotation.
```

**Symptom 3: with the line format, one field is empty or uncited.**

*Cause.* The API guarantees neither a value nor a citation for each requested field.

*Fix.* After parsing, test every expected field for a value and for at least one citation.